Detaching from `ant beta:sessions connect` takes Ctrl+C, or Ctrl+D if nothing is typed in the input line. Either key releases only the terminal. The Claude Managed Agents session continues running, and when you attach again with the same command of Anthropic's `ant` CLI, the full history is reloaded, including whatever happened while you were away.

```sh
ant beta:sessions connect sesn_011CZkZAtmR3yMPDzynEDxu7   # Ctrl+C to detach, run again to reconnect
```